The **Export** menu in Claude Desktop's configuration window produces files for a device management system after a single-machine test of Claude for Government. Before using it, check that **Trust bootstrap-delivered settings** in the **Source** section is off, so the exported files don't carry that setting. A profile built from the files must also set the fleet keys before deployment: `bootstrapUrl`, `disableDeploymentModeChooser`, and, on Claude Desktop 4.16336.0 or later, `deploymentMode`.